"I marked it sensitive, so why is it in here?" A developer of a crossword-hint agent has opened the Terraform state and found, in readable text, a value that no longer appears when she runs a plan.

With the Anthropic Terraform provider, which is in beta, she has met two mechanisms that cover different ground:

| Mechanism | Plan | State |
| --- | --- | --- |
| Value marked as sensitive | Hidden from plan output | Still stored |
| Write-only argument | Never stored | Never stored |

Marking a value as sensitive suits text that only needs to stay out of plan output, including the pull-request comments and CI logs that repeat it. A write-only argument sends its value to the API and leaves it out of both places. The secret arguments of `anthropic_beta_vault_credential`, such as `token_wo`, work this way, and so does a deployment's GitHub repository token.